**Q: I run on-call for a small infra team and I'm curious what "fixing" looks like at Anthropic. Once Claude Tag has diagnosed a CI incident, what does it do about it?**

According to Anthropic CI engineer Sachin Malhotra's August 18, 2026 account, the most frequent path is a fix delivered as a PR, which the on-call engineer reviews, merges and deploys. Claude Tag also tells the team when it needs to drain or cordon off certain sections of its Kubernetes cluster. A rarer case is a demand surge, where Claude gives instructions for scaling up some of the infrastructure. These paths sit alongside feature-flag rollouts, which a separate Claude Code agent handles. Malhotra added that whether Claude should fix incidents will vary from team to team.